# Decision record: adopt `ant apply` for Claude API resources

**Status:** accepted.

**Context.** Our agents and the resources around them change often, and we want every change to pass through pull-request review. We also want to stop pasting one resource's ID into another's configuration.

**Decision.** Each resource becomes a file in the repository, synchronized by the `ant` CLI command `ant apply`. It covers agents, environments, skills, memory stores, deployments and vaults, and needs CLI version 1.30.0 or later.

**Reasons.**

- One command serves the whole life of a file. Its first application creates the resource; once the file is edited, the next run plans an update.
- References are relative paths. Where the API expects an ID, we name the other resource's file, as in `environment_id: ../environments/cloud.yaml`. The command creates things in dependency order and inserts the real IDs, so file order is not our concern.

**Obligations we accept.**

1. Run the command from the repository root. The first run puts the lockfile, `claude-lock.json`, in whatever directory it was launched from.
2. Commit the lockfile. It records the ID each file created, plus the organization and workspace. A run on a laptop or in CI that lacks it has no memory of earlier work and makes duplicates where we wanted updates.
3. Move to CLI 1.40.0 or later before writing a path under `multiagent.subagents.predefined_agents` or `multiagent.workflows.predefined_agents`.

**Everyday procedure.** Edit a file, then:

```bash
ant apply .
```

Approve the plan it shows, and commit the files together with `claude-lock.json`.